The daily Security posture check in the Compliance API compares stored attestation activities from the Activity Feed with the endpoint's current results, and it has one blind spot. It cannot find a missing activity for an attestation that the response leaves out on an automatic control. Either the response carries no sign of that attestation, or it carries only the `status` `failed`, which looks like the status the automatic check itself gives.